**`CLAUDE_CODE_DISABLE_FILE_CHECKPOINTING` in VS Code and the desktop app**

`CLAUDE_CODE_DISABLE_FILE_CHECKPOINTING` stops Claude Code from snapshotting the files Claude edits in the VS Code extension's chat panel and in the desktop app's Code tab. Use it there instead of the `fileCheckpointingEnabled` key. It stops snapshots in the terminal as well. Put it in the `env` block of your user settings, `~/.claude/settings.json`, on the machine where the session runs:

```json
{
  "env": {
    "CLAUDE_CODE_DISABLE_FILE_CHECKPOINTING": "1"
  }
}
```